**Working Through a Legal Task in Harvey Workflows**

Harvey's legal AI platform lets customers select Claude models across key product surfaces, including Assistant, Vault and Workflows. The purpose is to review and draft documents faster and more efficiently, in the voice and tone of the customer's organization or its end customers. Workflows, which turns a complex legal task into an end-to-end interactive journey, is the surface that Anthropic's case study singles out as well suited to Claude's instruction-following capabilities. Drawing on the description by Niko Grupen, Harvey's Head of Applied AI, a lawyer's part in a workflow looks like this:

1. **Engage the Harvey agent.** Instead of wrestling with natural-language prompts, you work with an agent that guides the process.
2. **Respond to its requests.** The agent proactively asks for input and poses follow-up questions.
3. **Let it do the heavy lifting.** That work happens behind the scenes.
4. **Review intermediate work product.** The agent surfaces it for you to examine.
5. **Step in at checkpoints.** Every checkpoint lets you add, edit, delete or reshape content before giving what Grupen calls your "stamp of approval."
6. **Receive the result.** The Harvey system produces the final work product from there.

The checkpoints make this a human-in-the-loop approach, in which a person reviews and approves content before the system finishes the job. At the time of the case study, Harvey planned to expand Claude's role in areas where deep reasoning matters most, and it was particularly excited about the growing interplay between models and agents as it appears in products like Workflows.